A command-line data-cleaning tool hands part of its job to a helper agent, and users want to watch that helper's explanation print as it is written.

In Claude Managed Agents (beta), a subagent's live previews, called event deltas, appear on its own child thread stream. The Python SDK opens it with `client.beta.sessions.threads.events.stream`, taking the thread ID first and the session as `session_id`. Here `child_thread` is a thread with a non-null `parent_thread_id`.

```python
with client.beta.sessions.threads.events.stream(
    child_thread.id,
    session_id=session.id,
    event_deltas=["agent.message"],
) as stream:
    for event in stream:
        match event.type:
            case "event_delta":
                print(event.delta.content.text, end="")
            case "agent.message":
                print()
                for block in event.content:
                    if block.type == "text":
                        print(block.text, end="")
                print()
            case "session.thread_status_idle":
                break
```

Fragments come from `event.delta.content.text` and may be incomplete. The authoritative wording is in the `text` blocks of the buffered `agent.message`'s `event.content`, which the tool prints afterward.